Per-group skill usage rows can add up to more than the organization's total in Claude Enterprise analytics. The cause is overlap: someone who held two RBAC groups during a UTC day, even briefly, is attributed to both groups for that day, so the rows do not divide usage exclusively. This is how the Claude API's beta endpoint `GET /v1/organizations/analytics/skills` (which requires the `read:analytics` scope) behaves when its `group_by[]` parameter is set to `rbac_group_id`.